**I have a token-counting payload for api.anthropic.com with a system prompt, tools and thinking. How much do I rewrite for Google Cloud or Microsoft Foundry?**

Almost nothing. The examples for Claude's Token Count API on Google Cloud (Anthropic managed), Google Cloud (Google managed) and Microsoft Foundry send the same body fields as the one for `api.anthropic.com`: `messages`, `model`, `system` (an array of text blocks), `thinking` and `tools` (each with a `name` and an `input_schema`).

```json
{
  "messages": [{"content": "Hello, world", "role": "user"}],
  "model": "claude-opus-5-5",
  "system": [{"type": "text", "text": "Today's date is 2024-06-01."}],
  "thinking": {"type": "adaptive"},
  "tools": [{
    "name": "name",
    "input_schema": {
      "type": "object",
      "properties": {"location": {"type": "string"}},
      "required": ["location"]
    }
  }]
}
```

The Google managed example has one extra field: it also sends `"anthropic_version": "2026-10-21"` in the body.